`/bug` and `/feedback` are the Claude Code commands whose reports were narrowed in version 2.1.273. From the last API request, the reports were changed to include only the model-behavior params, which are the model, the system prompt and the tools. Request metadata is omitted, and so are the `CLAUDE_CODE_EXTRA_BODY` fields.